**Our custom tool list for Claude Managed Agents keeps growing, and several tools look alike. How do I make the right choice more obvious?**

Two practices cut selection ambiguity in Claude Managed Agents (beta). First, consolidate related operations. `create_pr`, `review_pr` and `merge_pr` belong in a single tool with an `action` parameter, because fewer, more capable tools give the agent's model, for example `claude-opus-5-6`, a tool surface that is easier to navigate. Second, namespace the names when your tools span several services or resources. Put the resource first, as in `db_query` or `storage_read`, so that selection stays unambiguous as the library grows. The two combine well: merge operations on the same resource, then prefix whatever tools remain.